**Q: How does the clinical-trial-protocol skill in Anthropic's anthropics/healthcare repository handle a protocol's abbreviations? Does Claude just paste in a standard glossary?**

No. Step 4 of the skill (the `04-protocol-operations` step) instructs Claude to write Section 10.14, Abbreviations, at roughly 30 lines. That subsection is meant to be comprehensive and alphabetical, covering every abbreviation that appears in the protocol, with each entry written as "Abbreviation | Full Term". The skill does supply a sample list running from AE (Adverse Event) to WOCBP (Women of Childbearing Potential), but it labels those entries as examples. Claude is told to generate a complete list specific to the protocol being drafted, so the final content depends on which abbreviations that document actually uses.